# Review comments on a plan that depends on the MCP Registry

A developer drafted this plan for a server browser inside a Model Context Protocol (MCP) client. It relies on the official MCP Registry, the catalog and API for publicly available MCP servers.

```text
1. Deploy our own copy of modelcontextprotocol/registry as a supported product.
2. Count on an official client SDK for all registry calls.
3. Assume that Registry API v1 is generally available by launch.
4. Show the registry's pick for the best server in each category.
```

**Line 1.** The code in that repository supports the official hosted instance only, and external deployments are not its intended use. The MCP Registry Working Group makes no commitment to an enterprise-ready or reusable implementation, so the plan should not treat a copy as supported.

**Line 2.** Client libraries, either generated or hand-maintained, that ease integration with the registry API for clients and sub-registries are in the group's scope. Being in scope does not mean delivered: the group's charter, last updated on 2026-07-30, showed client SDK generation and publication as Ideating, with a Q3 2026 target.

**Line 3.** The same version of the charter had Registry API v1 GA at Ideating with no target date, which gives no schedule to build on. By comparison, the alignment of the Server Card format with `server.json`, the registry's server description format, was In Progress with a Q2 2026 target.

**Line 4.** Ranking or choosing between server implementations for clients or end users is out of the group's scope. Any recommendation has to come from somewhere other than the Working Group.